Before relying on an answer about prices or jobs, a reporter at a small local newspaper wants to know where the numbers come from. He also finds raw statistics hard to explain to readers.

The marketplace listing for the USAFacts Government Data Connector speaks to both concerns. It says the connector gives answers centered in real data from dozens of federal sources, and it names the Census Bureau, BLS and Treasury as examples. The listing also says the data comes with added context to help Claude interpret and explain the numbers. USAFacts organizes and maintains the data.

To get such an answer, the reporter starts his prompt to Claude with "use usafacts" and then asks about his topic, such as inflation or unemployment.